**The fresh `cursor` that accompanies `truncated: true`**

In the Model Context Protocol Events extension (SEP-3415, created 2026-10-05), the `cursor` returned next to `truncated: true` is a new position chosen by the server. A cursor is an opaque string marking a place in the event stream, and `truncated: true` means events were skipped. When a gap occurs, the server resets to a position it is able to serve from, hands that position back as the fresh `cursor`, and carries on delivering. The client never reconnects and never resubscribes because of this flag.